**Q: I want some agent PRs to skip Agent Approval Check. Exempting them by branch name seems like the safe, simple way, doesn't it?**

It isn't safe. Agent Approval Check, the human-approval gate for agent-authored PRs in anthropics/claude-code-action, does have an input called `exempt_head_branches`, which auto-passes pull requests whose head branch matches a glob pattern. Its README warns you to leave that input empty, because branch names are attacker-controlled and therefore not a safe place to encode trust.

The action's other auto-pass input is `exempt_path_prefixes`. It passes PRs that touch only the path prefixes you list. Both inputs are empty by default.